A freelance developer's setup script asks the Claude platform to make a new working area for a client, and the call returns an error. His instinct is to run it again, but he first wants to know whether anything was actually made.

If the error code is `workspace_created_incomplete`, something was. The Claude platform Workspaces API returns it with HTTP 503 when the Workspace was created but some of what the request asked for did not take effect, or may not have. The details object, `WorkspaceCreatedIncompleteErrorDetails`, has two members:

- `error_code: "workspace_created_incomplete"`
- `workspace_id: string`

The `workspace_id` string is the ID of the Workspace that the request created. The developer should not send the create request again. He should save that ID and read the error's `message`, which says what to do with that Workspace.